**Blackthorn Forge MCP: Running Salesforce Events Through Claude**

Blackthorn Events is a package that turns Salesforce into an event platform. Blackthorn Forge MCP for Native Salesforce Event Management is the company's MCP server for that package, and it is listed in the Claude marketplace. An MCP server gives Claude a set of tools that it can call in another system. In this case the tools let Claude operate Blackthorn Events directly, with no exports and no copy-paste.

The server works live against a Salesforce org, meaning an organization's own Salesforce instance. Through it, Claude can create, query and report on six kinds of event data: events, attendees, tickets, sessions, forms and email campaigns.

Blackthorn built the server for planners, marketers and ops teams who run their events on its Salesforce-native package.

The connection is authorized with Salesforce OAuth 2.0 + PKCE. Blackthorn's listing gives two figures for the size of the toolset. The body of the listing says that, once connected, Claude gets 94 tools across the event lifecycle, while the headline description speaks of "over 100 available tools."

On the question of where the data lives, Blackthorn says that Salesforce stays the system of record, the authoritative home of the data. Reads and writes travel through standard Salesforce APIs into the Blackthorn-managed objects that the team already uses. According to Blackthorn, the server keeps no shadow database and makes no bulk copy of the customer's CRM data.